**I'm new to the Claude Compliance API. When somebody hooks up outside content so it syncs into Claude chats, which event should I look for?**

Look for `claude_chat_sync_source_created` in the activity feed returned by `GET /v1/compliance/activities`. A sync source is a connection that syncs external content into Claude chats, and this activity is recorded when one is connected. Three fields describe it. `claude_chat_sync_source_id` is the tagged ID of the chat-scoped sync source that was created. `provider` names the external provider behind it, for example `github` or `google_drive`. `resource_descriptor` is a short provider-specific identifier for the connected resource; it is optional and nullable, so your parser has to handle it being missing or `null`. The activity also includes an `actor`.